**My app throws a huge number of errors on a bad day. Can I feed the whole 24 hours of logs to Claude in an automated debugging job?**

Put a cap on it instead. When you set up an automated debugging workflow, such as a daily GitHub Action that passes CloudWatch logs to Claude for fixing, set reasonable limits on the number of errors processed so that you stay within context windows. You should also include logic to deduplicate similar errors, so that repeats of the same failure are collapsed and Claude works on the unique errors. Both measures belong in the workflow from the start.